# Why a coding SDK suits general-purpose agents

The Claude Agent SDK began, by the account in the README of Anthropic's Claude Agent SDK cookbook recipes, as an internal tool that Anthropic engineers built to speed up their development workflows. Its architecture was designed to handle the complexity of software development. The README says that this design proved remarkably well suited to creating general-purpose agents, so the SDK became an effective agent-building framework inadvertently.

The README's description of Claude Code gives the background, since it says that what makes Claude Code special isn't just code understanding. It credits Claude Code with splitting a complex task into manageable steps autonomously, choosing which tools to use and when, and keeping context and memory over long-running tasks. It adds graceful recovery from errors, with a change of approach when needed, and a sense of when to ask for clarification versus when to go ahead on reasonable assumptions.

Developer behavior supplied the pattern. Once the Claude Agent SDK and its GitHub integration had been released, developers began to use it for tasks far beyond coding. Some built research agents that gather and synthesize information from multiple sources, and others built data analysis agents that explore datasets and generate insights. Workflow automation agents took on repetitive business processes, monitoring and observability agents watched systems and responded to issues, and content generation agents created and refined various types of content.

The recipes in the `claude_agent_sdk` directory of anthropics/claude-cookbooks aim to show how to build agents with the SDK for any domain or use case, from simple automation to complex enterprise systems.